Three months after rollout, Tomás, who administers Claude Enterprise for a marketing agency, assumes everyone follows the onboarding email he sent about which model to use for which job. He has never checked.

He should periodically audit which models users actually select. The Analytics page at claude.ai/analytics shows spend by model, and the spend report export breaks spend down per user and per model, so he can compare real choices with the organization's defaults.

A large gap between usage and defaults is a signal to look at the guidance itself. If copywriters are running routine drafting on a much heavier model than the default, Tomás checks whether his model guidance is landing, meaning whether people received it, understood it and are applying it. Model choice has a direct and significant impact on spend, so the audit is worth repeating.